**Where do I tell Anthropic to trust my AKS pods?**

*I've finished the Azure side of Entra Workload Identity on Azure Kubernetes Service (AKS). What do I set up at Anthropic so the pods can call the Claude API?*

Open the Workload identity page in the Claude Console at `platform.claude.com/keys/workload-identity`, click **Connect workload**, and pick the **Microsoft Entra** tile. The wizard creates three resources for Workload Identity Federation: a federation issuer that registers your Entra tenant's issuer URL, a service account that the workload's rule targets, and a federation rule that matches claims in the Entra token. You don't have to use the wizard. The Admin API accepts the same issuer and rule values, so either route produces the configuration that your AKS pods need.